**Q: We move our `cache_control` markers on each request, and our serializer doesn't keep JSON keys in a stable order. I assumed any byte difference kills earlier thinking on Claude Fable 5.1. Do we need to freeze all that?**

No. The Claude API's preserved-thinking check, which matches each replayed thinking block against the system prompt, tools and messages that preceded it, disregards `cache_control` markers and JSON key order. It also disregards request parameters outside `system`, `tools` and `messages`. Moving a marker or emitting keys in a different order therefore isn't an edit on Claude Fable 5.1 or other preserved-thinking models. The `prefix_diff.py` script, which compares consecutive captured requests, skips the same things and won't report them as mismatches.